**Q: Is it true that League lets Claude approve vendor security assessments on its own, with nobody checking?**

No, a human still signs off. Anthropic's case study on League says a Claude skill now completes vendor security risk assessments in 15 minutes, work that used to take multiple weeks. Of the last 53 assessments at the time of the case study, 49 were validated as safe by Claude and then signed off by a human. The case study also reports that the response times of League's security team fell from more than 3 weeks to a few hours.